**Prepaid Claude usage with a hard cap and no seat fee**

An agency looking for a Claude product with no seat minimum and no charge per seat has an Anthropic option that is paid for in advance. Usage is bought in fixed increments, and a hard not-to-exceed cap applies. To learn the price, the agency contacts Anthropic sales. These terms belong to Anthropic's FedRAMP High application, Claude for Government.